**Can someone paste a curl command for removing a user from an RBAC group? I'm not sure how to pass my key.**

Send the API key as a Bearer token in the `Authorization` header. Here is the call to the Claude API's beta Remove RBAC Group Member endpoint:

```bash
curl https://api.anthropic.com/v1/organizations/rbac_groups/$RBAC_GROUP_ID/members/$USER_ID \
    -X DELETE \
    -H 'anthropic-version: 2026-10-21' \
    -H "Authorization: Bearer $ANTHROPIC_API_KEY"
```

Set `RBAC_GROUP_ID` to the ID of the role-based access control group, `USER_ID` to the ID of the user, and `ANTHROPIC_API_KEY` to your key. The `anthropic-version` header is optional. This works only for Claude Enterprise organizations, and not on groups provisioned by an identity provider (source type `"scim"`).